**Naming a Node/TypeScript MCP server**

Names such as `github-mcp-server`, `jira-mcp-server` and `stripe-mcp-server` put the integrated service first and end in a fixed suffix. They are examples of the pattern `{service}-mcp-server`, which a Model Context Protocol (MCP) server's name must follow under the project configuration items of a checklist in Anthropic's mcp-builder skill. That checklist closes the Node/TypeScript MCP Server Implementation Guide, which covers v1 of the TypeScript SDK (`@modelcontextprotocol/sdk`); a separate v2 guide is the one for new servers.